**Our organization is on zero data retention. Do we have to skip the beta that continues long Claude responses across requests?**

You can use it. Resumable Messages are eligible for zero data retention (ZDR). When a turn pauses, the API returns a resumption token that you send back to continue, and since you are the one holding that token, the pause adds no retention under ZDR.

Two limits remain. The model you pick may have data retention requirements of its own, and those continue to apply. Also, message threads and Message Batches aren't eligible for ZDR, whether or not Resumable Messages are enabled.